When a product manager asks whether a feature change reopens a review written months earlier, a cited answer can be ready in minutes in Claude Cowork. No explanation of where reviews are stored is needed in the prompt, because the skill handling it already has that knowledge. The user fills in the blanks of `/brief does [the new request] change our conclusion on [the prior review]?`, which invokes the Legal plugin's `/brief` skill on that one question.